Legistry is a connector listed in the Claude marketplace for German companies in the GmbH or UG legal form. Its listing names three areas: company formation (Gründung), bookkeeping (Buchführung) and annual financial statements (Jahresabschluss). In practice the listing describes looking up bookings and receipts, writing invoices, and preparing filings for the tax office (Finanzamt) and the trade office (Gewerbeamt).